Agents have a lower successful task completion rate than workflows. In a Claude application, an agent means that Claude is given basic tools and formulates its own plan, while a workflow means a predefined series of calls to Claude. The lower success rate is one of the downsides that a developer weighs against the flexibility of agents.